A controller at a company that holds crypto already works in Claude Code. She wants help there with her blockchain books: managing ledger entries, understanding transactions and checking balances. The TRES Finance plugin is built for that work. Its README describes it as the official TRES Finance plugin for Claude Code, covering blockchain accounting workflows, ledger management and transaction analysis. It is listed in the anthropics/claude-plugins-community GitHub repository, in the `tres-finance-plugin` folder.

The plugin is organized as a set of skills, each in its own folder under `skills/`. The one for her balance checks is `tres-asset-balance-validation`, which validates balances against DeBank, including DeFi positions. Its instructions are in `tres-finance-plugin/skills/tres-asset-balance-validation/SKILL.md`.